Oksana builds dashboards for a greenhouse operator. Her app gets readings from a server as a sentence like "68°F, partly cloudy" and uses fragile pattern matching to pull the numbers out. A small change of wording on the server breaks her charts.

The Model Context Protocol (MCP) offers structured content for data of this kind. A tool can return a JSON value in the `structuredContent` field of its `tools/call` result. This is a different field from `content`, the array of content objects in which her text currently arrives.

Structured content is optional, and a tool may return only text. Oksana therefore asks the server's maintainer to put the readings in `structuredContent`, and she writes her client to look for that field without assuming that every tool provides it.